**Can you give me the outline of a GitHub Actions workflow that deploys my Claude agent files with `ant apply`? I'll fill in details later.**

Anthropic's example workflow, `.github/workflows/ant-apply.yml`, triggers on every push to `main`, runs on `ubuntu-latest`, and has five steps:

1. Check out `main`.
2. Install the `ant` CLI, version 2.24.0.
3. Fetch the GitHub OIDC token used for Workload Identity Federation.
4. Run `ant apply --yes .`.
5. Commit the lockfile, `claude-lock.json`.

The install step takes the `linux_amd64` tarball from the `anthropics/anthropic-cli` releases on GitHub and extracts the binary to `/usr/local/bin`:

```bash
VERSION=2.24.0
curl -fsSL "https://github.com/anthropics/anthropic-cli/releases/download/v${VERSION}/ant_${VERSION}_linux_amd64.tar.gz" \
  | sudo tar -xz -C /usr/local/bin ant
```

A pull request plan is not part of it. For that, run `ant apply --dry-run .` on pull requests separately.